A pottery studio's class-booking bot asks Claude to return each reservation as JSON, and its developer is about to write a cleanup routine for schema keywords that Claude can't accept. With structured outputs, the Claude API feature that has Claude answer in JSON fitting a schema, most SDK helpers already do that cleanup. Given a schema that uses unsupported features, they work in this order:

1. Strip unsupported constraints such as `minimum` or `maxLength`.
2. Write each stripped constraint into the field's description.
3. Set `additionalProperties: false` on every object.
4. Keep only string formats from the supported list.
5. Check the response against the original schema with all its constraints.

The last step happens only when the helper is one that validates responses. The Java SDK is an exception to the whole sequence: it doesn't transform schemas, and its local schema validation rejects unsupported constraints.